Confirmation that a project was deleted through the Claude Compliance API comes as the constant string `"claude_project_deleted"` in the `type` field. To learn which project was removed, read `claude_project_id`. The same value is always repeated in `id`, but that field is deprecated and `claude_project_id` should be used instead. These fields make up the `ProjectDeleteResponse`, the reply to this request:

```
DELETE /v1/compliance/apps/projects/{project_id}
```